**Q: I've always started Claude's answer with "{" to skip the intro. No downside, and it works everywhere, right?**

Neither part holds. That trick is prefill, a partial assistant message ending the request, shown in the Claude Cookbook recipe "Prompting Claude for JSON mode" (March 3, 2024) as the last Python `messages` entry:

```python
{"role": "assistant", "content": "Here is the JSON requested:\n{"},
```

It removes the preamble, but Claude also loses the chance to do chain-of-thought reasoning before the JSON starts. Only the legacy Claude Haiku 4.5 (`claude-haiku-4-5`) accepts it. Claude Opus 5.5, Claude Sonnet 5.5, Claude Fable 5.1 and Claude Haiku 5.5 return a 400 when a request ends with an assistant message. For guaranteed JSON on those models, use structured outputs: `output_config.format` with a JSON schema.